**Q: I've been letting an LLM grade every assertion in my Agent Skill evals, including things like row counts. Is that the best setup?**

It's the simplest setup, but not the best one for mechanical checks. Handing the outputs and the assertions (the pass/fail statements about each output) to an LLM and asking it to evaluate each one is the easiest way to grade.

For assertions that code can check, write a verification script instead. Examples include whether a file is valid JSON, whether the row count is correct, and whether a file exists with the expected dimensions. Scripts have two advantages here: they are more reliable than LLM judgment for mechanical checks, and you can reuse them across iterations of the eval loop. Your row-count assertions belong in a script.